**Building a switch statement for failed bucket attaches. What values do I match on, and do I need rollback logic?**

Match on `error.details.error_code`. When an Admin API request that attaches a customer-owned Cloud Storage bucket to a workspace fails under Enterprise Frontier Safeguards (EFS, in beta), these are the attach codes:

- `storage_verification_failed`
- `human_review_on_with_external_storage`
- `approval_required`
- `baa_confirmation_required`
- `workspace_policy_violation`
- `storage_not_attachable`
- `storage_profile_mismatch`

A request that fails with one of these changes nothing, with one exception: the error's `message` can list changes that were saved. Log the `message` and read it before assuming the workspace is untouched. Keep a default branch as well, because other errors exist, such as `grant_required` and errors on `transcripts_storage`.